The `tools` field of a sub-agent's `AgentDefinition` in Anthropic's Agent SDK workshop (anthropics/agent-sdk-workshop, Python) lists the tools that the sub-agent can use. A sub-agent is a specialist that takes delegated work from the main agent. Each item in the list is a tool name that follows this pattern:

```
mcp__category__tool
```

When you want whole categories of tools instead of individual names, use the workshop's `_tools_for(...)` helper.